**Q: A friend at another company showed me Claude Slides and it looked great. Our Claude Enterprise organization is HIPAA-ready and I can't find it anywhere. What am I missing?**

You aren't missing anything. Claude Slides is in beta and is not available yet for HIPAA-ready Claude Enterprise organizations. The same is true of two other beta products, Claude Design and Claude Docs. All three are also excluded from Anthropic's Business Associate Agreement (BAA), the agreement covering its HIPAA-ready services. Their status differs from that of a feature like Skills, which isn't covered by the BAA but which an Owner can still turn on in an organization that has enabled HIPAA.